**Weird tickets. How do I test Claude's routing on them, and what's a passing score?**

Build a dedicated test set of edge cases, meaning unusual or complex support tickets, and measure routing accuracy on it. The goal for edge case handling is at least 80 percent accuracy on these challenging inputs. That bar sits below the 90–95 percent that industry benchmarks often set for routing accuracy overall. Edge case handling belongs to the criteria that are standard when an LLM such as Claude does the routing, so include it in the benchmarks you agree on with your support team.